**Error codes of List Files (Claude API)**

List Files, the Claude API endpoint at `GET /v1/files`, has four specific error codes. Each arrives with HTTP status 400 and appears in the response body as the value of `error.details.error_code`:

- `claude_code_key_creator_not_member`
- `cmek_key_disabled`
- `cmek_key_network_blocked`
- `organization_on_hold`

These four are not the only possible failures. Like any method of the Claude API, List Files can also return the general HTTP errors.